**Decision guide: who should get your Claude artifact?**

An artifact is a page or document that Claude builds beside your conversation, and it has its own link. The Share button offers two ways to let a team view and edit the same artifact: add specific teammates by email, or share with everyone in your organization and send people the link.

**Choose named teammates when** only a few people should see it. Add just those people.

**Choose the whole organization when** anyone there may see it. On Team and Enterprise plans, this setting does not limit the audience to those who received your link. Any person in the organization can open the artifact. Look through its contents before you pick this option, and include the saved entries (the information people have entered into the page, a paid-plan feature) in that review.

**Then decide how easy it should be to find.** On Team and Enterprise plans, an artifact shared organization-wide may also appear on Explore. Explore, currently in beta, is a page on the web and in the desktop app where coworkers browse shared artifacts.

| You want | Setting in Share |
|---|---|
| A few specific people | Add them by email |
| Everyone, possibly found by browsing | Share with the organization |
| Everyone, found only through the link | Share with the organization and turn off Show on Explore |

**What stays the same in every case.** The people you share with get the artifact and its comments. Your conversation with Claude is not shown to them.